Per call or per client: that is the choice when Python code must tell the Claude API which workspace to use, as it must with an organization-scoped Developer API key. Naming the workspace for one Messages call uses `extra_headers` in the Claude Python SDK:

```python
message = client.messages.create(
    model="claude-opus-5-6",
    max_tokens=1024,
    messages=[{"role": "user", "content": "Summarize this note."}],
    extra_headers={"anthropic-workspace-id": "wrkspc_01AbCdEfGhJkLmNpQrStUvWx"},
)
```

Setting it once, so that all requests from a client carry it, uses `default_headers` on the constructor:

```python
client = Anthropic(
    default_headers={"anthropic-workspace-id": "wrkspc_01AbCdEfGhJkLmNpQrStUvWx"},
)
```